**Webhooks or the SSE stream for Claude Managed Agents: how do I pick? And what kinds of things can webhooks even report on?**

Pick by how closely you need to follow the work. Sessions are long-running, and most real-time interaction with one happens over the SSE event stream. Webhooks, a beta feature, serve a different need: they notify your application of major state changes, such as a session going idle or terminating, so you don't have to poll.

Webhooks also reach beyond sessions. The event families include session, vault, vault credential, agent, deployment, deployment run and environment events. A service that needs to hear when a deployment pauses or a credential stops refreshing fits webhooks, while live back-and-forth with a running agent belongs on the stream.